# Review comment: auto mode needs a test-running stop hook

**Proposal under review.** "Run Claude Code in Auto permission mode to refactor the authentication module. The classifier reviews Claude's actions, so no further check is needed."

**Comment.** Auto is a sound choice for this kind of hands-off task. Claude runs by itself while a separate model, the classifier, inspects most actions ahead of execution and watches for anything that escalates past the request. The second sentence of the proposal, however, expects something from the classifier that it does not do.

The classifier evaluates intent. It does not evaluate correctness, and it will not catch whether code works. If Claude is asked to refactor authentication and produces broken authentication, the classifier waves it through, because broken is not the same as dangerous. Under this proposal the refactor could finish with no objection from the classifier and still leave code that fails.

**Requested change.** Pair auto mode with a stop hook that runs the project's tests. The stop hook does its work once Claude finishes, so the two safeguards cover different moments and different risks:

- While Claude runs, auto mode watches what Claude is trying to do, guarding intent before most actions.
- After Claude finishes, the stop hook confirms that the code actually runs, guarding correctness.

**Suggested wording.** "Run the authentication refactor in Claude Code's auto mode, with a stop hook that runs our tests when Claude finishes."